The office manager at an architecture studio wants her administrative staff to progress from one-off requests in Claude Cowork to work that happens on its own. She needs a path between those two points.

Anthropic's curriculum for Claude Cowork lays out three durability levels, ordered by how long a feature affects your interactions with Claude. Staff begin at Basic, which covers the initial prompt, model selection, embedded questions and output review. The exercise is to write a self-contained prompt and check what came back.

They move on to Middle, covering connectors, plugins and skills, where the aim is to shape a repeatable fetch-or-produce pattern. The last level, Lasting, covers scheduled workflows and multi-step automations, which shape work that runs without you. She can adapt the features at each level to match what her staff actually use.